**Q: Pasted the privacy policy URL into claude.ai and Claude says it can't open it. Now what?**

There are two fixes when Claude can't open a link in a claude.ai chat. You can turn on web search, or you can attach the document to the chat instead of linking to it.

Either one works for Anthropic's privacy policy at https://www.anthropic.com/legal/privacy. Once Claude has the text, ask it to answer from that document only and to cite the policy's wording, then verify the quotes yourself.

If you are on a Team or Enterprise plan, check with your administrator first. Those plans fall under Anthropic's Commercial Terms and Data Processing Addendum or your institution's own agreement, so that is the document to give Claude.